Priya is on call at a travel booking company and wants a terminal command for modifying a Claude API key that she can paste into the team's runbook. She is unsure how to pass credentials and what the smallest request looks like.

The Claude API's Update API Key endpoint has a documented curl call that serves as her template:

```bash
curl https://api.anthropic.com/v1/organizations/api_keys/$API_KEY_ID \
    -H 'Content-Type: application/json' \
    -H 'anthropic-version: 2026-10-21' \
    -H "Authorization: Bearer $ANTHROPIC_API_KEY" \
    -d '{}'
```

Two shell variables appear in it. `$API_KEY_ID` is the ID of the key being updated and sits in the URL path. `$ANTHROPIC_API_KEY` authenticates the call and travels as a Bearer token in the `Authorization` header. The body, `{}`, is an empty JSON object. To make the runbook entry useful, she fills that object with the optional `name` or `status` parameter.